**With a virtual speaker in the Zoom Video SDK for Windows, I assume every audio callback tells me which participant the audio belongs to. Correct?**

Only one of the three does. `IZoomVideoSDKVirtualAudioSpeaker`, the virtual speaker interface in the Windows API reference of the partner-built Zoom plugin (anthropics/knowledge-work-plugins), delivers an `AudioRawData*` (the raw audio object) to each callback. `onVirtualSpeakerOneWayAudioReceived` additionally passes an `IZoomVideoSDKUser*`. The mixed audio callback, `onVirtualSpeakerMixedAudioReceived`, and the shared audio callback, `onVirtualSpeakerSharedAudioReceived`, take the audio pointer alone.

```cpp
class IZoomVideoSDKVirtualAudioSpeaker {
public:
    virtual void onVirtualSpeakerMixedAudioReceived(AudioRawData* data_) = 0;
    virtual void onVirtualSpeakerOneWayAudioReceived(AudioRawData* data_,
                                                    IZoomVideoSDKUser* pUser) = 0;
    virtual void onVirtualSpeakerSharedAudioReceived(AudioRawData* data_) = 0;
};
```